`<kb_entry>` and `<answer>` are the two slots of a reply template for prompts that ground Claude in a knowledge base. The first records the knowledge base entry used, and the second carries the reply to the user. A `<response>` tag encloses both. Anthropic's IT support prompt introduces the template with "Respond in this format:".

```text
<response>
  <kb_entry>Knowledge base entry used</kb_entry>
  <answer>Your response</answer>
</response>
```

In that example, Claude's answer about a forgotten password filled the first slot with "1: Reset Active Directory password".